**I assumed that when I ask Claude Tag about a deal, it logs into Salesforce as me and sees what I see. Is that how it works?**

No. The Claude Tag Salesforce connector doesn't borrow your login or anyone else's. Claude connects with a credential of its own, and the connector authenticates through the OAuth 2.0 client credentials flow, using the client ID and client secret of an app created in your Salesforce org.

That app has a dedicated integration user set as its run-as user, so the calls land in Salesforce under that integration user. What Claude can reach comes from the Permission Set assigned to the integration user, scoped to the objects and fields that your admin chose.